**New to this. My first request to the Claude API came back 401. What should I look at?**

Start with the credential you sent. A 401 carries the type `authentication_error`, and it signals a credential issue, for example an API key that is malformed, has been revoked, or has expired.

The platform you call matters too:

- On Claude Platform on AWS, the 401 can also come from a problem with your AWS credentials or the request's SigV4 signature.
- On Claude Models on Google Cloud (Anthropic managed), it can mean something is wrong with your Google Cloud credentials.

Read the error message before replacing anything. If it begins `CORS requests are not allowed for this Organization`, your credential isn't the cause: a setting is blocking requests sent directly from a browser.